**String matching is allowed where a grading model is not**

Comparing the quotations in a reply against the text of the cited document takes only string matching. That is why an application around a one-question-at-a-time agent on Claude Managed Agents (beta) may do it, while a second model call that grades the reply is discouraged for multiplying cost. If a quotation does not match word for word, the application can return the answer to the session that wrote it, with retries capped at a few. The rule covers any check in the developer's own code that calls no model.